Forty-five days, extendable by another 45 days with notice, is the CCPA deadline for responding to a data subject access request (DSAR), while GDPR allows 1 month plus a 2-month extension. Beyond California, state windows differ and each one needs verification. These figures, current as of May 2026, come from the Privacy Currency Watch in the privacy-legal plugin of Anthropic's claude-for-legal repository, which also cautions that the plugin's own defaults may be outdated for the newest states.